Severity tiers in a Claude API preserved-thinking migration classify the causes of prefix edits. A prefix edit is a change to the system prompt, tools or earlier messages that invalidates later `thinking` blocks on models with preserved thinking, such as Claude Fable 5.2. Each tier is a property of the cause, such as rolling truncation or a re-rendered system prompt, and never of an individual conversation. When ordering the fixes for a harness (the code that builds requests), sort by tier first. Among causes that share a tier, rank by how much reasoning each one loses.